**Avoiding an over-broad consent prompt**

A consent prompt that asks for more than a connector's protected tools need can come from Claude's fallback behavior. With no guidance in the MCP server's `401` challenge, Claude asks for all scopes listed under `scopes_supported` in the protected resource metadata, and adds `offline_access` when the authorization server metadata includes it. A server using lazy authentication narrows the request by stating the minimum scopes in its `WWW-Authenticate` header. The optional parameter for this is `scope`, as in `scope="orders:read"`.